**Scheduled Cowork tasks and members with a chosen mode**

Scheduled Cowork tasks are left unchanged, and so are members who already chose an approval mode, when an owner stops new chats and tasks from opening in Automatically approve mode, in which Claude continues without asking about each step. On Claude Team and Enterprise plans that show **Chat** and **Cowork** separately, the owner makes that change under **Organization settings > Capabilities** by switching off **Start new tasks in "Automatically approve" mode**.